**Q: Logs show one help-center paragraph appearing three times inside a single search result we hand to Claude. What's the right cleanup?**

This happens when a search tool prints one list per sub-query and several sub-queries hit the same passage. Merge the lists so each passage is printed once, tag it with the queries that returned it, and keep the label the model cites it by. For example:

```text
[doc 4] (queries: "refund window", "late returns", "store credit")
<passage text, printed once>
```

Keep the text itself rather than a pointer to an earlier copy. Results from earlier turns should stay as they are. Check the numbers first, too: when repeats are a small share of your Claude API input tokens, skip this deduplication.